# Worked example: two failed writes to the Claude Desktop configuration

An administrator wants to change the inference URL in the Claude Desktop Enterprise Admin Console configuration by using the Admin API. She has saved the current document as `desktop-config.json`, at `version` 12, and builds the write body from it:

```bash
jq -e 'select(.version != null) | {config, status, group_settings, expected_version: .version}' \
  desktop-config.json > update.json
```

In `update.json` she sets `config.inference.baseUrl` to `https://svc:secret@gateway.example.com` and posts the file to `https://api.anthropic.com/v1/organizations/desktop_config`.

**First attempt: `400`.** The message reads `config.inference.baseUrl: must not embed credentials in the URL`. It has two halves, as `400` messages from this endpoint do: the field at fault and the rule that the field violated. A `baseUrl` with a user name and password inside it is not accepted. Since a `400` means that the server refused the document and stored nothing, she has no partial change to undo.

She removes `svc:secret@` from the URL. Because a new `baseUrl` changes where stored headers are sent, she also replaces each affected `[stored on server - enter a new value to replace]` placeholder with the actual header value, which avoids another `400`.

**Second attempt: `409`.** While she was editing, a colleague saved a change in the console. Her file still says `expected_version` 12, and that is no longer the current version. The field exists to stop this kind of overwrite; without it, the last writer wins.

**Third attempt: success.** She reads the configuration again, regenerates `update.json` from the fresh copy, reapplies her edits, and posts it. The response is the stored document.